Claude in Chrome reads visual data in the browser. When a user points Claude at a chart, Claude extracts the underlying numbers rather than only the values that carry labels. This works on dashboards, reports and data tools that don't offer easy exports. In a Claude Cowork task, that ability lets chart data from a website feed into an analysis alongside figures from local files.